**Which models can advise Claude Fable 5.2? I'm planning our move off Claude Opus 5.5 and would like to keep Claude Fable 5.1 in the advisor role.**

You can't keep it. The advisor tool, which is in beta, pairs an executor model with an advisor model, and each executor accepts only certain advisors. A Claude Opus 5.5 executor accepts several, including Claude Opus 5.5 and Claude Fable 5.1. A Claude Fable 5.2 executor accepts exactly two: Claude Fable 5.2 and Claude Mythos 5.2. Any other advisor gets a 400 error.

Plan on changing two model names together. When the executor becomes `claude-fable-5-2`, set the advisor's `model` to `claude-fable-5-2` or `claude-mythos-5-2`. Claude Mythos 5.2 is available only to organizations verified through Anthropic's verification programs.